Logs from one Claude API conversation might show reasoning on turns two and five and none on the turns in between. That mix is normal when Claude itself determines, request by request, whether to think before it answers. Code that processes the conversation should accept turns of both sorts. The behavior is called adaptive thinking.